**Why "n/a" can appear in a Claude Code hook log**

An "n/a" in place of a tool or event name in `~/.claude/hooks.log` means that the field was missing from the hook's JSON input. In Claude Code, `hook_event_name` is among the common input fields, while `tool_name` is an additional field that tool-related hooks receive. The fallback value comes from two jq filters, `jq -r '.tool_name // "n/a"'` for the tool and `jq -r '.hook_event_name // "n/a"'` for the event. Both belong to log-wrapper.sh, the example debugging wrapper in Anthropic's December 11, 2025 article on configuring hooks.